A small `↯` icon beside the Claude Code prompt means that fast mode, the faster and more expensive configuration for supported models, is active. You see it after turning the feature on with `/fast`, along with the message "Fast mode ON". If your model changed to Opus 5.5 at that moment, this is the default behavior on the Anthropic API, where Claude Code moves you off most models that have no fast mode.